A team segment, as handled by the Common Room prospect skill, starts with questions to the seller. Claude asks which teams the segment is for and which owner field matches records to reps. It also asks whether to pin the segment to each assignee's Home and whether to pin it to their "My segments", and the tool needs both answers. Claude then sets these four values:

```
personaIds, assignment, addToHome, addToMySegments
```